# Lab notebook: speed and output size across attempts

**Setup.** Claude API, server-side fallback beta, header `server-side-fallback-2026-07-01`. The request has `max_tokens` of 2000, `speed: "fast"`, and two named models in `fallbacks`, which are tried in order after a safety classifier refuses.

```json
"fallbacks": [
  {"model": "<model A>", "max_tokens": 1000},
  {"model": "<model B>"}
]
```

**Prediction 1: model B's limit is 2000, not 1000.** An attempt is assembled from the original request and its own entry, and nothing passes from one attempt to another. Fields such as `messages`, `system`, `tools`, and `tool_choice` arrive unchanged, and all attempts share the request's `service_tier`.

**Prediction 2: a stream may deliver more than 2000 tokens.** The cap applies to one attempt's output, so the streamed total can be larger.

**Prediction 3: a model without fast mode runs at standard speed.** For `speed`, `thinking`, `output_config.effort`, and `output_config.task_budget`, the order is the entry's value, then the request's value where the fallback model supports it, then that model's default with no error. An inherited `speed: "fast"` degrades to standard speed on the older `server-side-fallback-2026-06-01` beta as well.

**Prediction 4: moving `speed: "fast"` into the entry breaks it.** Written on an entry whose model has no fast mode, the value is invalid and returns a 400 error.

**Prediction 5: the older beta is stricter elsewhere.** With 2026-06-01, unsupported `thinking`, effort, or task budget gives a 400 error, and the remedy is to set the whole field on the entry.

**Measurement.** Log `usage.speed`. No other resolved setting shows up in the response.